**I'm new to this and haven't touched any settings. I assume Claude's Code Review defaults to the middle option rather than the lightest or the heaviest one. Is that right?**

Yes, that is correct. Claude's Code Review has three review levels, which determine how thorough a review is, and the default is Standard. According to Anthropic's Claude changelog, Standard offers "a balance of depth, speed, and cost". The other two levels sit on either side of it: Quick is a lighter pass that finishes fastest and costs the least, while Deep is the most thorough pass and takes the most time and money. In Code Review admin settings, the Review level menu shows the options as Quick, Standard (default) and Deep.